Two divisions of a furniture retailer buy cloud services separately: the web shop works on AWS and the showroom team works on Google Cloud. One developer has been asked to give both a product-advice assistant, and he wants to define its persona and tools once as a stored resource. He needs to know whether that approach is offered where each team works.

Claude Managed Agents fits. Its agent configurations, which are reusable and versioned definitions that you reference by ID when starting a session, are supported on four platforms:

- Claude API
- Amazon Bedrock
- Claude Platform on AWS
- Claude Models on Google Cloud (Anthropic managed)

On each of the four, the status is Beta and all models are covered. He should check the Bedrock-specific guidance before picking that route, because some agent configuration behavior works differently on Amazon Bedrock.